**Serval: an AI-native service management platform built on Claude**

Serval is a service management product listed on Claude Marketplace under the label "AI-Native Service Management | Powered by Claude." Its stated purpose is to resolve employee requests automatically, using AI agents built for IT and enterprise service teams. The product description, which comes from the provider, says that Serval automates employee requests, onboarding and offboarding, just-in-time access, and more.

The listing divides the work into two stages, one for building automations and one for running them. Administrators handle the first stage with Catalyst, Serval's AI agent powered by Claude. An admin describes the desired automation in plain language, and Catalyst drafts a code-based workflow from that description. The admin then reviews the draft and publishes it.

Employees meet the second stage through a separate component, the help desk agent. This agent resolves requests in Slack or Microsoft Teams. Serval's listing places a firm condition on it: the help desk agent uses only workflows that admins have approved and published.

Read together, the two stages put a human review step between what Catalyst writes and what employees can trigger. A workflow that Catalyst has drafted, but that no admin has yet approved and published, is not among the workflows that the help desk agent uses to resolve a request.